Switching between an ordinary conversation and a delegated task does not take a separate starting point in the Claude apps. On web, desktop and mobile, one message box serves both purposes. Picking "Chat" there gives a normal conversation, while picking "Cowork" and then describing the work hands it to Claude Cowork, the agentic product included in paid Claude plans. If neither choice appears, the account has the new Claude experience, where chat and Cowork are combined.